Cached messages are at risk on every thinking-capable Claude model when the request-wide effort level changes from one request to the next. Whether cached tools and the system prompt survive depends on the model. They can miss on Claude Mythos 5, Claude Fable 5, Claude Sonnet 5, Claude Opus 5 and models earlier than those, and they stay cached on the rest. The setting responsible is top-level effort, as distinct from per-message effort.